An ecologist studying gene expression in an uncommon species downloads public RNA-seq reads, but no reference genome is suggested for her organism. The nextflow-development skill in the bio-research plugin (anthropics/knowledge-work-plugins) auto-suggests genomes for organisms in its mapping, such as GRCh38 for human and GRCm39 for mouse. When an organism is missing from that mapping, the genome has to be specified manually.

The skill's GEO/SRA reference gives two ways to do it. She can list the available iGenomes references, or she can give nf-core her own reference files:

```bash
# Check available iGenomes
python scripts/manage_genomes.py list

# Or provide custom reference files to nf-core
nextflow run nf-core/rnaseq --fasta /path/to/genome.fa --gtf /path/to/genes.gtf
```

In the second form, `--fasta` takes her genome file and `--gtf` takes her gene file, with the placeholder paths replaced by real ones.